After cancelling a Claude Max, Ultra, or Team plan, or after receiving a refund for one, a subscriber can go on spending what has already been granted, but nothing new arrives. The amount in hand lasts until its expiry, which falls at the end of the billing cycle. This rule describes the monthly API credits that those three plans include.